A team that adds "Always write tests." to an agent's system prompt may wonder what becomes of the old prompt. In Claude Managed Agents (beta), it is still there: the version that contained it is left untouched, and the revised prompt belongs to a newly created version of the same agent. Any update that changes the agent works this way, because the agent object is immutable per version.